A language-tutoring app shows Claude's answers as they are written, using `client.messages.stream()` from the Anthropic TypeScript SDK. The developer also wants to record response headers and tries the trick that worked on ordinary calls: chaining `.asResponse()`. On the stream, that method isn't available.

The reason lies in the return type. `.asResponse()` belongs to `APIPromise`, the promise that most SDK methods return. Helpers such as `client.messages.stream()` and `client.beta.messages.toolRunner()` don't return an `APIPromise`, so `.asResponse()` can't be called on them.

Each helper has its own route to the response headers. For `client.messages.stream()`, the developer calls `.withResponse()` on the stream itself. For `client.beta.messages.toolRunner()`, a helper in the SDK's beta namespace, the route is SDK middleware. The tutoring app uses the streaming helper, so replacing `.asResponse()` with `.withResponse()` on the stream solves its problem.